Lena manages events for a nonprofit and is browsing the Claude connector directory for something that works with her ticketing service. The connector she finds is marked Community, while others nearby say Verified, and she wonders whether hers will be a cut-down version.

The Community or Verified label is a quality signal shown to users. A connector's tools run the same way under either label. Community is what Anthropic grants by default after an automatic scan for policy compliance. Verified listings have been through a higher-touch review in which reviewers ran a functional test of each tool. Both kinds must meet the same directory criteria.

One difference lies outside the tools themselves: for a directory connector, an MCP App's embedded websites and entry points are available only under a Verified listing.